Daniel edits a business newsletter and worries that an automated summary will supply plausible reasons for a sales dip when the filing gives none. His habit so far has been to reread every PDF himself.

A useful reference is the Claude Cookbook recipe "Using Haiku as a sub-agent", a Python example where Claude Haiku 5.5 works as a sub-agent, a model call that extracts information from Apple's quarterly statements for Claude Opus 5.5 to answer from. In the recipe's sample output, the Claude Haiku 5.5 sub-agent for Q3 FY2023 wrote "Not reported in this document" where the PDF lacked the content. It did this twice: once under the key contributors to changes in net sales, and once under forward-looking commentary, product launches or guidance.

This is the behavior of one sample run. For Daniel, such a line marks the places where another document has to be consulted.